**The `active-speaker` event in the Zoom Video SDK**

`active-speaker` is the client event that drives automatic switching in the speaker view example from the custom video guide of the partner-built Zoom plugin for Claude. The handler checks whether `payload.userId` is present and, if so, passes it to `setActiveSpeaker` on the `speakerView` object, the method that renders that user in the large main video.

```javascript
// Auto-switch to active speaker
client.on('active-speaker', (payload) => {
  if (payload.userId) {
    speakerView.setActiveSpeaker(payload.userId);
  }
});
```